**Q: My own MCP server in `claude_desktop_config.json` stays off. It's called `acme_tools` and IT's is `Acme-Tools`, so the names aren't even the same. What gives?**

Claude Desktop treats those two names as a match. Since v6.28899.2 (2026-11-19), a person's MCP (Model Context Protocol) server stayed off if its name matched a server that the organization provides, either one listed in the managed key `managedMcpServers` or one in an organization plugin. The rule covers servers from `claude_desktop_config.json` and servers from an extension.

A similar name counts, not only an identical one. `Acme-Tools` matches `acme_tools`, and `acme` matches `acme (prod)`. Changing case, swapping a hyphen for an underscore, or adding a suffix like `(prod)` won't avoid the collision.